"Putting controls around the model rather than assuming the model itself is the control" is how one Chief AI Officer summarized his firm's safety practice in September 2026. Before access widens, adversarial and failure scenarios are tested. In operation, the measures are data boundaries that have been approved, least-privilege access, permissions set per tool, logging and traceability, human review of material outputs, and escalation paths for edge cases. Safety is seen as a matter of product and operating model, not a single choice of model. The speaker was Charlie Flanagan of Balyasny Asset Management.